While reviewing a colleague's pull request, Tomasz notices that the reply to a key-removal call contains the same identifier twice under two different names. The script reads the shorter name, and he wonders whether the two could ever differ and which one the code should rely on.

The call is Delete External Key, a beta organization endpoint of the Claude API that deletes an external key config. Its success response looks like this:

```json
{
  "id": "ekey_01AbCdEfGhIjKlMnOpQrStUv",
  "external_key_id": "ekey_01AbCdEfGhIjKlMnOpQrStUv",
  "type": "external_key_deleted"
}
```

Both `id` and `external_key_id` hold the ID of the deleted External Key, and `id` always has the same value as `external_key_id`, so they never disagree. The `id` field is deprecated, and `external_key_id` is the one to use. Tomasz can ask for the script to read `external_key_id`, knowing that the value it gets will be identical.